To see a session's events one per line, each labeled with its kind, a Java developer working with Claude Managed Agents (beta) needs no streaming connection. Three lines of code request the event list for the session, walk through it, and print the type next to the event.

```java
for (var event : client.beta().sessions().events().list(session.id()).autoPager()) {
    System.out.println(event.type() + ": " + event);
}
```

This is the polling approach. The label comes from `event.type()`, and the thing being iterated is `client.beta().sessions().events().list(session.id()).autoPager()`.